A certificate authority (CA) added with an MCP tunnel setup token in Claude Enterprise stays on the tunnel even after that token is revoked. Revoking alone therefore doesn't show that the tunnel's CAs are all accounted for. For every token, print the CA fingerprints of the tunnel's installs, keeping in mind that the CA of a network forward proxy isn't expected to be one of them. Then ask an Owner to match them against **Certificates** on the tunnel's page.